An agent that cleans up a game studio's build folders has paused before running a tool. The developer sees that it targets the wrong folder, and he wants to refuse while explaining the mistake.

In Managed Agents, a call waits for approval under `always_ask`, or under `auto` with no determination. He can answer it from the `ant` CLI by attaching to the session:

```sh
ant beta:sessions connect <session-id>
```

While the call is waiting, the input line becomes **Allow tool call?** with three choices: **Yes**, **No**, and **No, and tell the agent why**. The CLI sends the answer as a `user.tool_confirmation` event, so he does not build the event by hand.

The third choice suits his case. He types a reason, such as the name of the correct folder, and the CLI sends that text as `deny_message`.